**Q: I logged `response.content` from Claude expecting a sentence and got an array of objects. How do I print just the words?**

That array is the normal result. In the Claude API TypeScript SDK, `client.messages.create` returns its reply as content blocks, not as one string. The type of `response.content` is `ContentBlock[]`, a discriminated union in which each block's `type` field identifies its kind. Walk the array and read `text` only after narrowing:

```typescript
for (const block of response.content) {
  if (block.type === "text") {
    console.log(block.text);
  }
}
```

Inside the `if`, TypeScript knows the block has a `text` property. Skipping the check and writing `content[0].text` produces a TypeScript error.